After signing in on his laptop with `ant auth login`, Callum begins a small helper for his Python meal-budgeting app. The helper's job is to dig out the saved token and hand it to the Claude SDK.

He can delete it. Once the `ant` command-line tool has stored an access token, the Claude SDKs and the CLI find it on their own. An SDK client created with no arguments uses the token, so Callum constructs his Python client without passing any credential. Java is the variation: there, the client is created with `fromEnv()`.

Other credentials take priority over the sign-in. If `ANTHROPIC_API_KEY` is set, the SDK and the CLI use it and don't look for a CLI sign-in, and a credential that code passes to the SDK comes before that variable. Callum checks that neither remains in his project.